Leila, an engineer at a travel agency, sees that a model is marked as able to search the web. Her application asks for one particular version of that tool, and she wonders whether the mark settles the question.

It doesn't. In the Anthropic Terraform provider's `anthropic_models` data source, two nested attributes report on the server tools:

```text
items.capabilities.server_tools.web_search.supported
items.capabilities.server_tools.code_execution.supported
```

Each is true when the model supports at least one version of the tool, not necessarily every version. A true value under `web_search` tells Leila that some version of the web search tool works with the model, without confirming that it is the version her application requests. The same reading applies to `code_execution` and the code execution tool. A supported tool can also be rejected for her organization, as when an admin has turned web search off.